Oksana runs a language-tutoring app and has drafted a custom tool of her own called `notes`, complete with a hand-made schema, as a place for Claude to keep track of things. A colleague mentions that the API defines an entry for this area.

The Claude Messages API (`POST /v1/messages`) has a memory tool, declared in the `tools` array with a versioned type and a fixed name:

```json
[
  {"type": "memory_20250818", "name": "memory"}
]
```

The name is always `memory`, so she cannot rename it to `notes`. That name is how the model calls the tool and how it shows up in `tool_use` blocks, the content blocks in a response that represent the model's use of a tool. Her response-handling code should therefore look for blocks whose `name` is `memory`.